Hospital capacity, injury and overdose deaths, and emergency department visits for youth mental health are the subjects of datasets that a Claude marketplace listing presents as new. The listing says of them, "This version adds new datasets," referring to the version of the plugin it describes. The plugin in question is PopHIVE Public Health Data.